**Shift+Enter and Vim motions in Claude Code 2.1.0**

Shift+Enter began working out of the box in iTerm2, WezTerm, Ghostty and Kitty with Claude Code 2.1.0, with no changes to terminal configs. That release also added Vim motions:

- `;` and `,` repeat f/F/t/T motions.
- `y` is the yank operator, with `yy` and `Y`.
- `p` and `P` paste.
- Text objects include `iw` and `a(`.
- `>>` and `<<` indent and dedent.
- `J` joins lines.